# Added checks and missing checks: a comparison from the anthropic-sdk-php review rules

REVIEW.md, the code review instructions for the Anthropic SDK for PHP (repository anthropics/anthropic-sdk-php), treats a check that was added very differently from a check that is absent. "Important" is its label for issues reported alongside functional bugs.

| Kind of check | When added | When missing |
|---|---|---|
| Client-side copy of validation that the API does | Important | Not reported |
| Runtime check of an API response, including a model's tool input | Important where the code could go on without it | Not reported |
| Runtime type check of input the caller's types cover | Important where the code could go on without it, even in a language that doesn't enforce those types | Not reported |

An added runtime check cannot be defended as giving a clearer error for a value that would fail anyway, or as more idiomatic or more robust. Reviewers likewise do not suggest a missing check as an idiom or for robustness.

The exceptions overlap only in part. Both rules exempt a value that decides a security or permission question. Both also exempt reading into an error body that may not be an object, where that read would otherwise throw, though the fields read still pass through as-is. The rule on new runtime checks has two more exemptions: a null check on an optional value, and a tool runner parsing a model's tool input into the tool's declared type.

Two related rules point the same way. Code that validates, reorders, defaults or drops part of a request the caller built is Important, and so is code that fails on an enum member, union variant or field this SDK version does not know. What an application can do to its own process, credentials or telemetry is not reported.